**Q: What should the spreadsheet actually look like when the datapack-builder skill is finished with it? I mean things like alignment, lines under totals and borders.**

Those details are listed under professional formatting standards in the final delivery checklist of the datapack-builder skill, which is in the investment-banking plugin of Anthropic's financial-services GitHub repository. Headers are bold and left-aligned, and numbers are right-aligned. Sub-items are indented consistently by 2 spaces. A single underline goes above subtotals, and a double underline goes below final totals.

The checklist also calls for frozen panes on headers, a consistent font throughout the Excel workbook, and minimal borders that are used only for structure. A last item asks for a clean, professional appearance throughout.